A procurement lead has many supplier agreements on file. Her questions are about the collection as well as single items: how many there are, which ones match a search, and what one of them has in its fields.

The Signeasy plugin for Claude includes five tools with contracts in their names, plus one for filters:

```
signeasy_query_contracts
signeasy_count_contracts
signeasy_aggregate_contracts
signeasy_get_contract_details
signeasy_get_contract_field_values
signeasy_get_repository_filters
```

The first three are named for querying, counting and aggregating contracts, which lines up with her questions about the whole set. The next two are named for getting contract details and contract field values. The last, `signeasy_get_repository_filters`, is named for getting repository filters. All six are among the 24 tools shown on the Signeasy listing in the Claude marketplace.